The lead of a market-research team lets Claude search the web through the Claude API and wonders how many searches happen each day. Token totals don't answer that, so she has started counting searches in her own logs.

Anthropic's Admin API already records the number. In the messages usage report at `usage_report/messages`, each result holds a nested `server_tool_use` object, and its `web_search_requests` field is the count of web searches. The request needs an Admin API key from the Claude Console (format `sk-ant-admin...`). With `bucket_width` set to `"1d"`, each time bucket in `data` covers a day, so this Python loop over the parsed JSON `response` prints daily totals:

```python
for bucket in response.get("data", []):
    searches = sum(
        result.get("server_tool_use", {}).get("web_search_requests", 0)
        for result in bucket["results"]
    )
    print(bucket["starting_at"][:10], searches)
```

The `{}` and `0` defaults keep the loop working when a key is absent.